A florist who has never programmed unboxes a maker kit and reads that the setup downloads a code repository. Her laptop has no version-control software, and she is unsure what she must install first.

For the m5-onboard skill in the cwc-makers plugin of Anthropic's claude-plugins-official repository, `git` is not required. When `git --version` fails, the `/maker-setup` command falls back to downloading the GitHub tarball with `curl` and `tar`, both pre-installed on macOS, Linux and Windows 10+. Python is different: it has to exist before the skill can do anything, since an interpreter cannot be bootstrapped from inside one. The skill makes this Claude's job. It tells Claude to run `python3 --version` or `python --version` and, if that fails, to install Python with the host's native package manager before running any `scripts/*.py` invocation.